**A temporarily overloaded service versus an internal fault**

Temporary overload is a condition that a Claude Managed Agents (beta) client handles by trying again with backoff. It can be recognized by HTTP status 529, whose error type is `overloaded_error`. An internal server error is reported separately, under its own status and name. A client that sees status 500 is looking at that second case, which the error body labels `api_error`.